**`claude-office-inflight` record lifetime**

`claude-office-inflight` is a local Claude for M365 store whose records are tied to tool calls. A record is deleted when its tool call ends, or when the user stops Claude, starts a new chat, or opens a saved conversation. It is also deleted while Claude waits for the user to answer a question or approve an action, then written again afterwards. If Office or the add-in closes or reloads mid-call, deletion happens the next time an add-in using the same store opens, once more than 10 minutes have passed since the call began.